To see what the Claude API has stored for one of the entities your platform serves, you look up that entity's user profile by its ID. The lookup is an HTTP GET request with the profile ID as the last segment of the path, and it returns that one profile. The endpoint that does this is called Get User Profile, and its method and path are:

```
GET /v1/user_profiles/{user_profile_id}
```